During a code review, Dmitri reads a colleague's Zoom Contact Center app. It keeps a single object holding whatever the agent is currently typing, and it only starts listening for conversation changes after the agent clicks the first button. He suspects both choices will cause trouble and wants something to cite.

The Zoom plugin for Claude, in Anthropic's knowledge-work-plugins repository, names both in its guide "Contact Center App Lifecycle and Context Switching" under failure modes to avoid. One is a single shared draft object for all engagements. The other is late event subscription, made after user interaction starts.

Dmitri's review comments follow the guide's recommended pattern. Drafts and workflow state should be stored by `engagementId`. The subscription to engagement context and status change events belongs in the app's setup, following SDK configuration and the initial context and status query, and before user interaction starts.